**So with a skill made by ppt-template-creator, I shouldn't be typing bullet symbols into the slide text myself, right?**

Right. The SKILL.md template produced by ppt-template-creator, a skill in Anthropic's anthropics/financial-services repository, says "Do NOT add manual bullet characters" because the slide master handles the formatting. Text goes in plain, and its place in the hierarchy is set through a paragraph level, where level 0 is a header and level 1 is a bullet:

```python
content = [
    ("Section Header", 0),
    ("First bullet point", 1),
    ("Second bullet point", 1),
]

tf.paragraphs[0].text = content[0][0]
tf.paragraphs[0].level = content[0][1]
for text, level in content[1:]:
    p = tf.add_paragraph()
    p.text = text
    p.level = level
```

Here `tf` is the content placeholder's text frame, and none of the strings begins with a bullet character.